Claude Code Action's contributing guide in anthropics/claude-code-action gives three debugging recommendations. It suggests `console.log` for debugging in development, GitHub Actions logs for runtime issues, and the act tool with the `-v` flag for verbose output. The example act command passes the Anthropic API key as a secret:

```bash
act push -v --secret ANTHROPIC_API_KEY="$ANTHROPIC_API_KEY"
```